**Q: Review notices in the beta Compliance API come in four kinds, so my parser can reject anything else. Correct?**

No, it should not reject other kinds. In Anthropic's beta Compliance API, `BetaComplianceReviewNoticeKind` is the kind of a review notice, and four types are documented:

- `BetaComplianceReviewNoticeKindResponseRequested`
- `BetaComplianceReviewNoticeKindWarning`
- `BetaComplianceReviewNoticeKindQuestion`
- `BetaComplianceReviewNoticeKindActionTaken`

The count of four is right, but the set is open. Anthropic's documentation for this type says: "New types can appear, so accept a type that you don't know." A parser that throws an error on a fifth kind would go against that instruction, so handle the four documented kinds and let an unfamiliar one through.